**I assumed the Wealth.com plugin for Claude only deals with wills and trusts. Is that all it covers?**

No, it covers more than that. Wills and trusts are two of the four document types that the Wealth.com listing names under document intelligence, and the other two are tax returns and statements. Document intelligence is itself only one of six key capabilities given for the plugin in the Claude marketplace. The remaining five are client lookup, estate snapshots, risk analysis, executive summaries and Annual Tax Lookback reports. Tax material therefore appears twice among the capabilities, once as tax returns handled by document intelligence and once as the Annual Tax Lookback reports.